Minutes after watching Claude call a weather feed, a developer at a kite-surfing school opens her status page and sees an older time under "last used". For another login, added yesterday, the cell is empty. She suspects a bug.

Both readings are expected in the Claude Tag API, the beta for Claude Enterprise organizations. A Bundle credential has three RFC 3339 timestamps. `created_at` records when it was added and `updated_at` when it last changed. `last_used_at` records its last use, with two caveats: it is `null` until the first use (`None` in the Python SDK), and it can lag behind the latest use. Her page should print "never used" for a null value and should not treat an older `last_used_at` as proof that a recent call went out without the credential.